When people on Claude.ai had Claude produce code, documents or interactive tools, they did more to direct the work and less to evaluate it within the chat. Description and delegation behaviors rose, while each of the three discernment behaviors fell: identifying missing context by 5.2 percentage points, checking facts by 3.7 and questioning reasoning by 3.1. The comparison, 1,209 conversations with such artifacts against 8,621 without, came from the AI Fluency Index, an Anthropic Education Report published on February 23, 2026.